SharedArrayBuffer is a requirement for the HD features of the Zoom Meeting SDK for Web, according to the zoom-meeting-sdk-web skill in the partner-built Zoom plugin for Claude. The skill names three features that depend on it: 720p/1080p video, gallery view (25 videos) and virtual backgrounds. It lists the requirement among its key gotchas and points to `concepts/sharedarraybuffer.md`, a document that it describes as covering HD video requirements and COOP/COEP headers.